Each Monday a fleet manager asks which of two hundred vans are due for service. The Claude API agent behind the question fetches one van's mileage, returns to the model, fetches the next, and repeats, although no reasoning happens between fetches.

Programmatic tool calling fits this pattern. The model writes one script that makes the whole run of tool calls, and the model isn't sampled again until that script finishes. The repeated trips back to the model between fetches go away.

The feature has a fixed overhead, so some jobs gain little. Checking two or three vans is a job of a few small calls. Diagnosing a fault, where each lookup depends on the model reading the previous result, is also a poor match. The developer should use it for the long mechanical run and time the result.